Four `watch` commands, run in a `tmux` grid, give a live view of a run under the anthropics/cwc-long-running-agents harness:

```bash
watch -n 2 'tail -20 PROGRESS.md'                          # its own notes
watch -n 5 'git log --oneline -8'                          # work saved
watch -n 5 'find screenshots -name "*.png" | tail -5'      # what it sees
watch -n 2 'wc -l < .claude/.evidence-reads 2>/dev/null'   # evidence reads (resets to 0 after each gated write)
```

They show the agent's notes, its saved work, what it sees and its evidence reads. The last count returns to 0 after each gated write. No dashboard code is needed, because everything the agent does lands on disk.